**Q: Two features, one Claude model: autocomplete for tags, and a bot that refactors our codebase. Same effort level for both?**

Give each its own. Effort determines how many tokens Claude spends per response, and the level should suit the job. Tag suggestions are simple and speed-sensitive, which is the territory of `low`, where response times and costs can drop significantly. The refactoring bot is agentic coding, and that kind of work, like complex reasoning, benefits from higher levels.

In the Messages API the level is part of each request, in `output_config.effort`, so the two features can send different values to one model. Treat these choices as starting points. How much a level changes the results varies by task type, so evaluate both features on your own cases before you deploy.